An admin setting up or removing a marketplace's GitHub push webhook produces an entry in the Claude Compliance API activity feed at `GET /v1/compliance/activities`. The setup entry may report the numeric ID that GitHub assigned to the webhook and that the hooks API returned, in the optional field `github_webhook_id`. That entry has the type `marketplace_webhook_provisioned`. The removal entry has the type `marketplace_webhook_deleted`, and either one names the marketplace in `marketplace_id`.